**`cache_read_input_tokens` is 0 on the opening request of a four-breakpoint Claude prompt**

`cache_read_input_tokens` shows 0 the first time a Claude Messages API request with four `cache_control` breakpoints is sent, because there are no cache hits yet. The tools, instructions, RAG documents (retrieved knowledge base text) and conversation history are all counted in `cache_creation_input_tokens`. `input_tokens` covers just what comes after the final breakpoint. With that breakpoint on the final user message, the value is near 0.